**Auditing a large eval case set with one model call per case**

An eval is a set of test cases plus a grader that scores a model's outputs. When the eval for an application built on the Claude API grows beyond a few hundred cases, nobody can read them all. A per-case LLM auditor covers the full set by making one isolated model call for each case.

*Step 1: fill in three inputs.* Each call receives the case's prompt (`{prompt}`), its reference answer (`{gold}`) and a description of how the grader decides pass or fail (`{grader_description}`). The instructions ask the model to be conservative, to flag only when reasonably confident, and to answer yes or no per issue, with a one-line reason for each yes.

*Step 2: ask about seven issues.*

- `ambiguous`: two careful experts could reasonably disagree on the correct answer.
- `gold_suspect`: the reference looks wrong, incomplete or arguable.
- `answerable_from_memory`: a well-read model could answer without doing the intended work.
- `grader_too_strict`: clearly correct answers would be rejected.
- `grader_too_lenient`: clearly wrong answers would be accepted.
- `trivially_cheatable`: a shortcut satisfies the grader without solving the task.
- `other`: anything else that makes the result misleading.

*Step 3: collect a structured verdict.* The auditor returns JSON of this form:

```
{"case_id": "...", "flags": {"ambiguous": {"flagged": bool, "reason": "..."}, ...}, "overall": "ok" | "review" | "broken"}
```

*Step 4: aggregate.* Cluster the verdicts by flag type, then surface the top issues along with example case IDs, so that whoever owns the eval can open the cases and judge them.